**Q: I expected `client.messages.create()` in the Anthropic Python SDK to give me a dict once I set a JSON schema. Instead I'm looking at content blocks. What did I miss?**

Nothing went wrong. With a raw schema for structured outputs (the feature that makes Claude's reply follow your JSON schema), `create()` returns the JSON as text inside a content block, and parsing it is your step. Find the first block whose `type` is `"text"`, then run `json.loads()` on it:

```python
response = client.messages.create(
    model="claude-opus-5-6",
    max_tokens=1024,
    messages=[{"role": "user", "content": "Extract the email: reach Ana at ana@example.com."}],
    output_config={
        "format": {
            "type": "json_schema",
            "schema": {
                "type": "object",
                "properties": {"email": {"type": "string"}},
                "required": ["email"],
                "additionalProperties": False,
            },
        }
    },
)
text = next(block.text for block in response.content if block.type == "text")
contact = json.loads(text)
```

After that last line, `contact` is a Python dict.